**The token works for API calls but has the wrong audience for linking**

Reusing the JWT that gets you Claude API access as the client assertion for `auth.claude.com` often sends the wrong audience. In the Linked billing beta of Claude Platform OAuth, this comes up when your federation rule leaves its audience empty: federation then wants `https://api.anthropic.com`, client authentication wants only the **Expected audience** from the **Client authentication** tab, and these usually differ. Obtain two JWTs from your identity provider. The federation one goes in the file named by `ANTHROPIC_IDENTITY_TOKEN_FILE`, the other in the file named by `CLIENT_ASSERTION_FILE`.